**Plugin error types that left the beta namespace (Anthropic PHP SDK 1.21.0)**

`plugin_name_taken`, `registration_pending`, `scan_failed`, `scan_pending`, `skill_name_taken` and `unsupported_charset` each have error and details types in the Anthropic PHP SDK. For beta callers, version 1.21.0 (2026-12-14) removed the Beta prefix from those types and moved them out of the beta namespace. In the same release, the target of a plugin installation setting lost its `organization_member` variant.